# How to relay API output into a new request in the Anthropic Ruby SDK

These steps follow the contributor guidance in CLAUDE.md of anthropics/anthropic-sdk-ruby for sending data received from the Claude API back to it intact.

**1. Expect data the SDK doesn't model.** The converters, which turn response data into model objects, never raise on unfamiliar input. An unknown enum member arrives as the raw String. An unknown `type` within a union of models is coerced best-effort into the nearest known variant class, where `#type` returns the raw String and `#to_h` still exposes the unknown fields. Only wholly unmatched values remain Hashes, so a class match can receive unknown data; check `type` or the generated constants when it matters.

**2. Carry the model or a copy of its raw hash across.** Rebuilding from typed readers is risky, since they raise `ConversionError` for values that failed coercion, although `model[:key]` still returns the raw value. The hash from `to_h` is the model's live storage, so duplicate it before editing:

```ruby
raw = model.to_h.dup
```

**3. Normalize keys once, at the boundary.** Request bodies use symbol keys. A stray `"model"` string key in a user hash once sent that field twice on the wire.

**4. Use wire names and wire formats.** `Converter.dump` supplies the wire names, for example `format` and not `format_`. A `Time` is sent as RFC 3339 with `iso8601`, never with `to_s`.

**5. Omit what you don't mean to send.** `BaseModel#to_h` and request hashes retain any key that was ever set, so an explicit `nil` goes out as `null`, and the API handles `null` differently from a missing key. Build hashes without those keys, and apply overrides by deleting the key on `nil`, not through `Hash#merge`.